**Graceful failure handling in a plugin command**

Graceful failure handling with helpful error messages can be written into a Claude Code plugin command as plain instructions to Claude. One sample does so with four directions under the words "If validations fail:". They cover naming the validation that failed, supplying the values or locations that were expected, proposing corrective actions and recording troubleshooting steps. These directions close `build-env.md`, the validated-input example in the command-development skill of the plugin-dev plugin, kept in the repository anthropics/claude-plugins-official.